**Decision guide: approve or deny a pending spend limit increase request**

Admins of a Claude Enterprise organization can act on members' requests for a higher spend limit, the cap on usage credit spending per period, through the Claude Enterprise Admin API. The API is in public beta and is available on Enterprise plans with usage credits enabled. Either action needs an Admin API key with the `write:spend_limits` scope and the request's `slir_` ID in the path.

**When the member should get a new limit,** call `POST /v1/organizations/spend_limit_increase_requests/{spend_limit_increase_request_id}/approve`. You supply `amount`, because the request itself names no figure. The call writes a per-user spend limit at that amount and marks the request `approved`. Its response is the request object plus a `spend_limit` field describing what was written: an `spl_` ID, a `scope` of type `user`, and the `amount`, `currency` and `period`.

**When the answer is no,** call `POST /v1/organizations/spend_limit_increase_requests/{spend_limit_increase_request_id}/deny`. It returns the SpendLimitIncreaseRequest in status `denied`. No amount is involved, and the body accepts only the optional boolean `suppress_notification`.

**When deciding about the denial email,** remember that `suppress_notification` defaults to `false`. Pass `true` if Anthropic should not email the member about the denial.

**When an approval has already gone through,** deny is not a way to reverse it. The API rejects that call with 400 and "spend limit increase request is already approved". A repeated denial of a denied request returns 200 instead, and that difference lets automation separate a retry from a conflicting decision.